**Worked Example: A Due Diligence Matter in Harvey**

This hypothetical example follows a law firm team through a due diligence matter, the review of a company's documents before a deal, using Harvey, the legal AI platform powered by Claude. Each capability is described as Harvey's Claude Marketplace listing presents it.

**Step 1: Question the documents.** The team uploads the target company's contracts and filings; case materials can be uploaded as well. Harvey's document analysis accepts questions across thousands of documents at once. A lawyer asks which contracts contain a particular clause, and Harvey reads across the whole set, answers, and shows exactly where in the documents the support appears.

**Step 2: Automate the report.** The team sets up an agent for the due diligence report. Workflow automation in Harvey covers multi-step tasks, and the listing gives due diligence reports, disclosure reviews, and regulatory filings as examples. It divides the labor this way: "Your team handles the judgment calls; Harvey handles the rest."

**Step 3: Draft the memo.** A partner asks Harvey for a first draft of a memo. The drafting feature covers any legal document, including a contract, brief, memo, or filing, and it draws from the firm's precedents while adapting to the matter at hand.

Across steps like these, the listing says, Harvey applies purpose-built AI to complex legal workflows and keeps everything grounded in the firm's documents, its precedents, and trusted legal sources.